`/tasks` in Claude Code was reorganized in version 2.1.285, released September 29, 2026. Background work that Claude Code runs for itself was folded under a single row labeled "System tasks". To see the individual tasks inside it, select that row in the list and press Enter.

```
/tasks
```